Before any Windows C++ code can embed a Zoom meeting, the developer needs a local copy of Zoom's native SDK. The place to obtain it is the Zoom Marketplace (marketplace.zoom.us), and the download arrives as a zip file that has to be extracted. In the partner-built Zoom plugin for Claude, kept in Anthropic's knowledge-work-plugins repository, the Windows Meeting SDK skill (`zoom-meeting-sdk-windows`) gives that file's name as `zoom-meeting-sdk-windows_x86_64-{version}.zip`.